Three different failures from a partner's MCP server all come back to Ingrid's client as HTTP 400, and her error handler shows users the same vague message for each.

The JSON-RPC code in the error body distinguishes them. MCP's modern era (the 2026-07-28 revision) introduces a richer error taxonomy through SEP-2243 and SEP-2575:

- `-32020` with HTTP `400` means a required mirrored header was missing or wrong.
- `-32021` with HTTP `400` means the request omitted a client capability that the server requires.
- `-32022` (UnsupportedProtocolVersion) with HTTP `400` means the version is unsupported, and `data.supported` lists the supported versions.
- `-32601` with HTTP `404` means method not found.

Ingrid can branch on the code instead of the status, reading `data.supported` when she receives `-32022`. While debugging, the MCP Inspector's **Protocol** tab renders each spec error distinctly, and its **Network** tab shows the HTTP layer.